Not every improvement to an agent's reusable instructions has to be written by a developer ahead of time. Lessons surface while a job is under way, for example when a build reveals that one step in a skill no longer fits the project. Claude Fable 5 does a good job of taking what it learns from the task at hand and updating its skills as it goes.